`hooks_applied` is an optional boolean on `SDKControlInitializeResponse`, the type that `initializationResult()` returns in the TypeScript Agent SDK. It reports whether Claude Code registered the `hooks` that the `initialize` request carried. The SDK sends that request once when the session starts and sends it again on every `reinitialize()` call. If the request had no hooks in it, Claude Code leaves the field out. Agent SDK v0.3.238 or later is required.

```typescript
hooks_applied?: boolean;
```